**Tool definitions without `inline-tools-2026-09-15`**

The `inline-tools-2026-09-15` beta is what makes a Claude API tool definition replaceable during a conversation. When a request doesn't use it, no content block can change a tool under the same name. The other header for mid-conversation tool changes, `mid-conversation-tool-changes-2026-07-01`, works by reference only: it adds and removes tools by name. An application without the inline beta should therefore keep each tool's text frozen for the whole conversation and introduce revised text in a new conversation.